**Stopping a tool result from triggering an MCP write**

Repository files and MCP server results may contain text from outside your team, and that text can tell an agent to change data through an MCP tool. With Claude Managed Agents (beta), begin by leaving unneeded tools disabled. Then ask two questions about each remaining tool that writes. Are its changes irreversible? Should it take more than words in a tool result to run it? A yes to either one means a person should approve the calls, which is the `always_ask` permission policy.